"No action needed" is one of four sections in the sweep report produced by the policy-monitor skill of the privacy-legal plugin, in the GitHub repository anthropics/claude-for-legal. A sweep scans saved outputs, such as privacy impact assessments and DPA (data processing agreement) reviews, against the privacy policy. This section lists the outputs that were scanned and showed no gaps, which confirms that they were reviewed.